Marta is renaming a database column across forty files in Claude Code. The session's automatic reviewer blocked Claude's script several times, so she approved it herself. Now she is being asked to confirm individual edits and commands, some of them from a script that started minutes ago.

This is expected in Code Mode, the experimental, off-by-default Claude Code feature (v2.1.323 or later) in which Claude writes JavaScript that makes several tool calls in one step. In auto mode, a classifier reviews the code, not each tool call. When Marta approves code herself after repeated classifier blocks, Claude Code can ask her about the tool calls inside that code. It can also ask about calls in earlier code that is still running. She should stay at the terminal and answer each prompt, because with no IDE connected a prompt can carry a countdown that ends in refusal.